**Questions for validating a Claude skill in more depth**

Do several runs with similar inputs give comparable results, can a person new to the domain use the skill successfully, and do its examples match what it really does? Anthropic's guide "How to create Skills" groups these questions under functional tests. A second group asks whether the skill activates for explicit requests and for naturally worded ones, and whether it remains inactive when it is irrelevant. The guide calls those triggering tests, and suggests both groups to authors wanting deeper validation of their custom instructions for Claude.